**Formatting the console address for risk detection emails**

The console address given to a self-hosted Claude Managed Agents server has two rules. It uses `https`, and it stops after the scheme, host, and port, with no path following. Breaking the first rule puts `console.url is not an https URL` in the server log, and breaking the second puts `console.url carries a path` there. Both are corrected in the `console.url` setting, which risk detection emails rely on for their console link, followed by a restart.